**Display order in streaming thinking summaries**

"Streaming thinking summaries" names a Claude API technique with a two-part display. First, the application shows a summary of Claude's thinking, putting it on screen as it arrives. Second, the application shows the answer. What the user sees in the first part is a summary of the thinking. Anthropic lists the technique among its thinking examples, each of which pairs a sample with its result.